Yuki runs dozens of internal tools where bot updates merge on their own, and she is tired of summoning Claude by comment every time one breaks.

By default, PR Steward, the Claude feature that pushes fixes to pull requests, doesn't start by itself on a listed bot's pull request when GitHub's auto-merge is on. Yuki can change that by adding `allow_auto_merge: true` under `steward:` in `.claude/skills/steward/SKILL.md` on the default branch:

```yaml
steward:
  bot_authors: ["bot:renovate"]
  allow_auto_merge: true
```

With the key set, a fix can merge before any person reads it, and her branch rules decide whether it needs a review first. For a pull request that PR Steward skipped before she added the key, Yuki has the bot push to it again.